At a print shop, a job has to be set up in a fixed order in the scheduling software. The production lead recorded the order once and would rather Claude halt and tell her than improvise when the screens look unfamiliar.

This calls for the Strict playback mode, one of three strictness levels that Anthropic suggests in "Best practices for computer and browser use with Claude" (May 13, 2026) for replaying a recorded demonstration. In Strict mode Claude is told to follow the steps exactly, and to stop and report if the UI has changed too much. Anthropic describes it as good for compliance-sensitive workflows where the exact sequence matters.

The shop's developer applies it by including the strictness parameter in the context prompt that accompanies the recorded steps and screenshots. The other levels, Adaptive and Goal-oriented, allow more departure from the recording. The guidance covers the Claude 4.6 family and Opus 4.7.